`"omitted"` was the default of `thinking.display` when Claude Fable 5 and Claude Mythos 5 launched on June 9, 2026, matching Claude Opus 4.8, Claude Opus 4.7, and Claude Mythos Preview. Readable summaries of the thinking are returned once the value is changed:

```
display: "summarized"
```

The raw chain of thought is never returned. In a multi-turn conversation on the same model, thinking blocks must be passed back unchanged.